**My lead agent gets an urgency instruction, but its helpers still dawdle. Did Anthropic test wording for both?**

Yes. Anthropic measured two prompt changes together on Claude Opus 5.5 over the Claude API: an urgency sentence and an elapsed-time clock, a running count of seconds like `[elapsed 252s]`. The sentence appears at the end of the task in the agent's first `user` message, separated from the task by a blank line, and again at the end of every brief given to a helper agent. A brief would end like this:

```
<the helper's brief>

Time matters here: do not spend time that can be avoided, and the earlier a correct result is obtained, the better.
```

The published results describe the sentence and the clock as a pair, using this exact wording.